"Let members request connectors" is an organization setting in Claude that controls connector requests. With requests on, users who can't add connectors themselves can select "Request" on a connector's page in the Connectors Directory to ask an owner to add it. Requests are on by default on Team plans. On Enterprise plans they are off by default, and nothing changes until an Owner turns the setting on. Only Owners and Primary Owners can change it; other admins can see the setting but can't change it.